A team lead at a language-tutoring startup is estimating the work for three desktop clients and wants to know on which operating systems his developers must draw the video themselves.

The Zoom plugin's Linux Video SDK guide, in Anthropic's knowledge-work-plugins repository, compares the platforms. The Zoom Video SDK on Windows offers a Canvas API, meaning built-in rendering, which draws to an HWND. On macOS the Canvas API draws to an NSView. Both platforms also offer a Raw Data Pipe that hands the app YUV420 frames. Linux has the Raw Data Pipe alone.

For his estimate, the Windows and macOS clients can choose between SDK rendering and raw frames. The Linux client has no such choice, so its plan must include a custom renderer that consumes YUV420 frames.